When a request to turn a disabled Claude API key back on fails, it may be one of the general HTTP errors that any method can return, or an error specific to the Enable API Key endpoint, `POST /v1/organizations/api_keys/{api_key_id}/enable`. To identify an endpoint-specific error such as `org_api_key_limit_exceeded`, read the response body and look at the value of `error.details.error_code`.